# Choosing when PR Steward starts on your pull requests

PR Steward is an agent that works on the GitHub pull requests you open, in repositories where it's on. It pushes commits for review feedback and attempts to fix failing checks and merge conflicts. One personal setting decides how much it does for you. Open **PR Steward** in **Settings > Code** on claude.ai (https://claude.ai/settings/claude-code#pr-steward) and pick one of four options. You need a connected GitHub account to change it.

**You want to be the only person who can start it.** Pick **Off**. PR Steward then starts only when you add the `claude-pr-steward-watching` label or comment `@claude steward` yourself.

**You want teammates to be able to call it in too.** Pick **Only when tagged**. The same label and the same comment start it, and they can come from you or from a teammate with write access.

**You want it everywhere it can run.** Pick **Act on its own**. PR Steward starts on each eligible pull request that you open, and this includes repositories that an Owner or Claude Ship admin set to **Manual**.

**You want to choose the kinds of work it takes on.** Pick **Customize**. You select what it works on, and each repository's own setting decides when it starts. Moving to **Customize** from **Off** or **Only when tagged** therefore means that PR Steward can begin by itself.

| Option | Who or what starts PR Steward |
| :- | :- |
| **Off** | You |
| **Only when tagged** | You or a teammate with write access |
| **Act on its own** | PR Steward, on each eligible pull request |
| **Customize** | The repository's setting |

The page shows **Act on its own** as selected before you have chosen anything. That display is not yet your choice: until you pick an option, PR Steward follows each repository's own setting.